**What a user receives along with a prepared entry**

A user who has a journal entry prepared with Anthropic's finance plugin should get more than the formatted entry. Claude is told to add the calculations behind it, whatever it flagged for review or follow-up, and posting instructions, either for keying the entry manually or as an upload format for the user's ERP system. A comparison with the previous period's entry of the same type is included when that entry is available. These five deliverables are the final step of the plugin's `journal-entry` skill.